The **Workers** tab belongs to an environment in the console of a self-hosted Claude Managed Agents server. It shows administrators the environment's workers, which run a blank agent's built-in tools such as `bash`. Administrators are also the people who create environments on the server.